The close in Anthropic's `k12-lesson-differentiation` skill is the ending of the chat message that delivers the artifacts, meaning the teacher plan and three tier documents. It has three parts in a set order: a learner-variability statement, lesson-specific next steps, and the satisfaction ask. Each has to appear in the chat message itself, because saying it only inside the printed plan does not count. The first two parts apply to the first output turn, and the ask applies to every output turn.